A sales trainer at an insurance brokerage has a folder of old call recordings and links to some recorded meetings. He asks a developer to load them all into Zoom Revenue Accelerator.

Two OAuth scopes, or permission strings, are involved, according to the granular scopes reference in the Zoom plugin, a partner-built Claude plugin in Anthropic's knowledge-work-plugins repository. Adding a conversation uses `zra:write:conversation` or `zra:write:conversation:admin`. That holds whether it is added by file ID or download URL, or by meeting record URL or meeting UUID. Uploading files is separate. "Upload IQ file", "Upload iq multipart file" and "Initiate and complete a multipart upload" use `zra:write:file` or `zra:write:file:admin`.

If the developer's job calls both the upload endpoints and the add endpoints, the unsuffixed pair is:

```
zra:write:file
zra:write:conversation
```